**Worked example: an in-house HR lead sets up the employment-legal plugin**

Suppose an HR lead at a company with its own legal team runs `/employment-legal:cold-start-interview`, the setup skill of the employment-legal plugin in Anthropic's claude-for-legal repository. The skill's instructions produce the following exchange.

Asked who will use the plugin day to day, she chooses the option for a non-lawyer with attorney access. Her termination memos, handbook drafts and investigation summaries will therefore carry the "research notes, review with counsel" header. Had she been a lawyer, they would carry the privilege header.

Claude then explains that it will stop before steps that have legal consequences: signing a contract, terminating someone, sending a demand, filing something, clearing a launch or responding to a regulator. At such a step it will ask whether she has reviewed the matter with an attorney, and it will put together a short brief so that conversation goes quickly.

For practice setting she answers in-house. That branch, shared with midsize and large firms, covers her reporting line, who approves terminations above the severance threshold, and who signs off on RIFs (reductions in force). A government, legal aid or clinic user would instead be asked who reviews work product, what the sign-off chain is for client communications, and whether each matter has a supervising attorney of record.

Next comes the escalation question: who signs off on a termination with discrimination or retaliation risk, an investigation that escalates, a borderline classification call, an accommodation denial, or a decision above her authority? She could give a name, a role or "I decide myself", and she names the general counsel. Claude records this under `## Practice setting` or in `## Who we are`, and it drives escalation routing in /termination-review, /worker-classification, /investigation-open and every other skill.